**When an MCP client re-fetches state, and when it ignores the gap flag**

An agent that subscribes to upstream events through MCP may be told that some were possibly skipped. If that loss matters, it can call tools to read authoritative state again, and it SHOULD save the new cursor, an opaque stream position, that the server returned. In the Events extension (SEP-3415, created 2026-10-05), the trigger for this handling is `truncated: true`. Event types that cannot replay history work differently: their `cursor` is `null` every time, leaving nothing to skip beyond, so the value of `truncated` SHOULD be `false` and the client SHOULD disregard it.